Malik is a developer at a staffing agency. He has written four scripts for filling out onboarding forms, and he keeps reminding his agent in chat which one runs next and which file to edit between them.

Those reminders belong in an Agent Skill as a workflow checklist. In `SKILL.md`, the skill's instruction file, he writes markdown checkboxes under "Progress:" and names the script or file for each step:

```markdown
## Form processing workflow

Progress:
- [ ] Step 1: Analyze the form (run `scripts/analyze_form.py`)
- [ ] Step 2: Create field mapping (edit `fields.json`)
- [ ] Step 3: Validate mapping (run `scripts/validate_fields.py`)
- [ ] Step 4: Fill the form (run `scripts/fill_form.py`)
- [ ] Step 5: Verify output (run `scripts/verify_output.py`)
```

The format suits this job because the steps have dependencies and a validation gate: the mapping is validated before the form is filled. The checklist helps the agent track where it is and avoid skipping a step.